**Auto mode checks on an LLM gateway**

**Auto mode** in Claude Desktop has a safety check that reviews Claude's actions and blocks the ones it judges risky. In Claude Desktop on third-party (3P) with a self-hosted LLM gateway as the inference provider, sessions by default ask the model provider behind the gateway to perform that review. Every request that asks for the review describes the session to both the gateway and the provider, with details such as folder paths and a user name.